**Runbook: spend alert on a service that uses server-side fallback**

Use this when costs rise on a service with server-side fallback enabled. The feature, in beta on the Claude API and Claude Models on Google Cloud (Anthropic managed) under the header `server-side-fallback-2026-07-01`, retries a refused request on another model. An attempt is one model's try at the request.

1. **Confirm that follow-up turns still send `fallbacks`.** While the field is present, sticky routing skips the first model on later turns, and the skipped attempt costs nothing. A deploy that strips the field from follow-ups gives up that saving on attempts that are likely to be declined.

2. **Look for fast mode.** Any attempt that runs in fast mode is charged under Fast mode pricing. To bring a fallback model back to standard speed and standard prices, set `speed` to `null` on its entry in `fallbacks`.

3. **Count midway declines.** In `usage.iterations`, the per-attempt record, look for declined attempts with output tokens above zero. These are billed. Switching the service to non-streaming calls is not a remedy: the response then leaves the partial output out, but that output is charged anyway.

4. **Don't treat missing credit as a fault.** The API applies fallback credit by itself, and it surfaces on the fallback attempt's entry as cache reads replacing cache writes. Zero is a legitimate amount. Turns that sticky routing served get no credit at all, so after step 1 is fixed, those turns will show none.

Record which step explained the alert, along with the model names from `usage.iterations` for a sample of affected requests.